**Self-hosted environments and the `memory_store` resource type**

Self-hosted environments in Claude Managed Agents take memory stores (beta) through the same mechanism as cloud environments: an entry in the session's `resources` array at creation. They are stricter about type, since `memory_store` is the only kind of resource they accept. A memory store is a collection of text documents that persists across sessions. Two platforms make an exception: on Claude Platform on AWS and on Claude Models on Google Cloud (Anthropic managed), a session on a self-hosted environment can't use memory stores.